**Before and After: The Expansion of Claude Certifications**

Anthropic announced three new role-based Claude certifications in a changelog entry on claude.com. The table compares what Claude Partner Network members could earn before that announcement with what they could earn once it was made.

| Certification | Before the announcement | After the announcement |
|---|---|---|
| Claude Certified Architect: Foundations | Available | Available |
| Claude Certified Associate: Foundations | Not yet available | New |
| Claude Certified Developer: Foundations | Not yet available | New |
| Claude Certified Architect: Professional | Not yet available | New |

The role-based lineup grew from Claude Certified Architect: Foundations to a set of four. Two of the additions brought in roles, Associate and Developer, each with a Foundations credential. The third addition, Claude Certified Architect: Professional, gave the Architect role a second credential next to its existing Foundations one.

In the same announcement, Anthropic said that preparation courses for certification are available in the Anthropic Partner Academy, which gives practitioners a place to study before an exam. It also stated that people who pass get a digital badge, so that a services firm can show clients that its practitioners are able to design and deliver Claude solutions. Access to the four credentials belongs to Claude Partner Network members, and firms can apply to the network.